# Which one wins? Precedence questions about Claude Code settings and environment variables

*Does an environment variable always beat a settings key in Claude Code?*
No. The outcome depends on the pair, and auto memory and command output go opposite ways.

*What happens with auto memory?*
The variable wins. `CLAUDE_CODE_DISABLE_AUTO_MEMORY` takes precedence over the `autoMemoryEnabled` key for one session, both for turning auto memory off and for turning it on. Writing `true` in the key is no stronger than leaving it out: `--bare`, safe mode or the variable can each still switch auto memory off for the session.

*What happens with command output?*
The key wins. `bashOutputMaxChars`, available in any settings file from Claude Code v2.1.261, caps the characters Claude receives inline from a Bash or PowerShell command that succeeds. Past the cap, the output is saved to a file and Claude gets its path with a short preview. While the key is set, the `BASH_MAX_OUTPUT_LENGTH` variable is ignored. The key takes a positive integer that is clamped to the range `4000` to `128000`, and leaving it unset gives a limit of 30,000 characters.

*If my shell exports a variable and the `env` setting defines it too, which value applies?*
The `env` setting, an object of variable names and string values in a settings file, overwrites the export. Among several settings files, the highest-precedence one supplies the value. Variables that Claude Code ignores in `env` are exceptions, and sessions started by the Claude Desktop app or a self-hosted environment runner ignore `env` for most variables that are already set.

*Can `env` undo a provider variable from my shell?*
Yes, by assigning it an empty string:

```json
{
  "env": {
    "CLAUDE_CODE_USE_VERTEX": ""
  }
}
```